**Q: I gave the Legal Builder Hub interview shorter verification windows than it suggested. My understanding is that my numbers overwrite the defaults in the profile. Is that right, and where would I find them?**

That's right. The legal-builder-hub cold-start-interview skill says tighter numbers from the user are written in place of the defaults. Had you said "use defaults," the default table would have been written unchanged.

Open your practice profile at `~/.claude/plugins/config/claude-for-legal/legal-builder-hub/CLAUDE.md` and look for the heading `## Freshness reminders`. It is inserted after `## Sources I trust` and before `## Installed starter pack`. Under it is a table with one row per content category (regulatory, procedural, stylistic, unknown), giving the maximum age before a reminder and the rationale.